If a launch keeps the same users, sectors and jurisdictions as the existing product, the question of touching a regulated sector, audience or jurisdiction is auto-skipped. Bringing in no new external parties skips the question about vendors, partners and integrations. Having neither new dependencies nor user-generated content skips the intellectual property questions on third-party code or content, open-source licenses and potentially infringing outputs. Those rules govern categories 6 (regulatory), 5 (third-party) and 4 (IP) in the fallback framework of launch-review, a skill of Anthropic's product-legal plugin in claude-for-legal.